A logistics planner keeps a year of shipments in one Excel workbook, with long ranges and many heavy formulas. She asks the Claude pane to reorganize the data, Excel turns sluggish, and she wonders whether the add-in is broken.

The slowdown follows from where the work happens. Claude for M365 does its work inside the Office app itself. A file with very large ranges, many shapes, or heavy formulas can make that app slow down or stop responding, and any heavy task in Office can do the same, with or without Claude.

She can lighten the load by giving Claude for M365 only what the task needs: name the sheet and range, or copy the required sheets into a new workbook. Splitting the job into smaller requests also reduces slowdowns.